An executive summary can be written inside the document itself, based on the memo's body and the source data its appendix references. That grounding in connected sources is a feature of Claude in Word, which belongs to the Claude add-in for Microsoft 365. Beyond new drafts, it handles in-place revision and reformatting, and it works with the document's comments and tracked changes.